# Briefing: Connectors for the `ip-legal` Plugin

**Subject.** `ip-legal` is the intellectual property plugin of Claude for Legal, Anthropic's suite in the GitHub repository anthropics/claude-for-legal. This briefing covers its MCP (Model Context Protocol) connectors, the servers that link Claude to outside systems, as CONNECTORS.md describes them.

**What ships by default.** Like all 12 plugins in the suite, `ip-legal` comes with Slack and Google Drive (`gdrive`). It also comes with three shared connectors:

- CourtListener, which is a default in legal-clinic, litigation-legal and law-student as well.
- Descrybe, which legal-clinic and law-student also carry.
- Solve Intelligence, which also ships with corporate-legal.

Courtroom5, by contrast, ships with legal-clinic only. The `.mcp.json` file in each plugin directory is the authoritative record of these defaults.

**What the maintainers still want.** The wanted list names connectors that would make specific plugins significantly more useful, and four entries concern IP work.

- IP management systems would provide full docket sync for `ip-legal` portfolio tracking. The named systems are Anaqua, Clarivate IPfolio, AppColl, Patrix, Alt Legal and FoundationIP.
- USPTO access by customer number would show status and deadlines for a full portfolio, not just per-application lookup.
- USPTO TSDR / Trademark Status would supply trademark status and deadlines for `ip-legal` brand management.
- Jira, Linear or Asana for OSS (open-source software) requests would let `ip-legal` OSS clearance monitor and respond to incoming tickets.

**A point to note.** Linear, Atlassian (Jira) and Asana already ship as defaults with product-legal. For `ip-legal` they appear on the wanted list only.